**Stop and restart order in the MCP tunnel stack**

When Docker Compose stops a Claude Enterprise MCP tunnel stack, the client goes down ahead of the proxy, and a Compose restart of the proxy restarts the client too. That ordering comes from `mcp-proxy: {condition: service_started, restart: true}` under `depends_on`. The service carrying it runs `connect --config=/etc/tunnel-client/config.yaml`, has `TUNNEL_ID` as an environment variable, and reads `./config/tunnel-client.yaml` and `./data/connect-token` through read-only mounts. Its name is `tunnel-client`.